A deny reason returned by an ask callback in the Anthropic Sandbox Runtime, as `{ allow: false, reason: '...' }`, is sanitized before it is stored. Each run of control characters (line breaks and tabs included) or invisible characters (zero-width characters and bidi controls) becomes one space. `<` and `>` are removed, and the ends are trimmed. The result is cut to 500 characters, counted as UTF-16 code units the way `String.prototype.length` counts them. If nothing remains, the reason falls back to `user denied`. Write it as one line of plain text.